Two eligibility rules are tied to the endpoints `/v1/sessions`, `/v1/environments` and `/v1/agents` on the Claude API. HIPAA eligibility is not offered, and zero data retention (ZDR) is likewise unavailable unless Managed Agents is self-hosted under Legacy ZDR. These rules and their endpoint list form the data handling terms for dreams, the research preview Claude Managed Agents jobs that curate an agent's memory store using earlier transcripts.